After approving a connector that many people wanted, Marek, a systems administrator, needs to see exactly whose requests that one approval settled. Matching dates by eye has proven unreliable.

List Connector Request Requesters, a Claude API endpoint at `GET /v1/organizations/connector_requests/{directory_connector_id}/requesters`, records the outcome on each entry. A decided request has a `status` such as `"approved"` (the other outcome is `"denied"`), along with the `resolution_id` of the decision that answered it, its `resolved_at` time and its `resolved_by` decider. Entries answered by one decision share that `rsln_`-prefixed `resolution_id`. Marek copies it from one entry and passes it in `resolution_ids[]`, which accepts at most 100 values. His code allows for `resolution_id` and `resolved_by` being null.

The Connectors API is in beta, needs `anthropic-beta: ce-connectors-2026-09-16`, and is for Claude Enterprise organizations only. It excludes Claude Platform (Claude Console) organizations and those with HIPAA readiness enabled.